**I'm the admin rolling out Claude at our nonprofit. What should I work through, and how long will it take?**

Claude Academy's Claude for nonprofits collection lists five resources under "For admins: set up your organization." Four are tutorials:

- "Claude for Nonprofits: Data handling and your AI use policy" (25 min)
- "Claude Enterprise Administrator Guide" (20 min)
- "Claude Cowork Enterprise Admin Guide" (20 min)
- "Scaling workflows with Claude at your organization" (15 min)

The fifth is a use case, "Generate an AI policy," which takes 15 minutes. None runs longer than 25 minutes, so you can fit them in one at a time.